**Q: How do I work out how many tokens a picture uses when I send it to Claude? Is it by file size?**

It goes by pixel dimensions, not file size. Each image sent to Claude through the Claude API counts as tokens according to this formula:

```
tokens = ⌈width / 28⌉ × ⌈height / 28⌉
```

The ⌈ ⌉ brackets mean that each division is rounded up to a whole number before you multiply. Take a 1000 × 500 pixel image. The width gives 1000 / 28, about 35.7, which rounds up to 36. The height gives 500 / 28, about 17.9, which rounds up to 18. Multiplying 36 × 18 gives 648 tokens. Round the two sides separately, since rounding only the final product gives a different number.